Mei's MCP (Model Context Protocol) server is not distributed through npm. When she opens the example GitHub Actions workflows for publishing to the MCP Registry, she sees Node.js setup, `npm ci` and `npm publish`, and assumes that none of it applies to her project.

Most of it does. The examples are written for an npm-based local server, but the MCP Registry publishing steps are the same for all package types. The npm steps only publish the underlying package. The part Mei keeps unchanged comes afterward: installing cosign, downloading and verifying `mcp-publisher`, logging in, and publishing. With the recommended OIDC authentication, which needs the `id-token: write` permission, those steps end like this:

```yaml
- name: Authenticate to MCP Registry
  run: ./mcp-publisher login github-oidc

- name: Publish server to MCP Registry
  run: ./mcp-publisher publish
```

The MCP Registry is currently in preview.